An hour after Lucía opened a pull request from a Claude Code cloud session, the automated checks failed and a reviewer left three remarks. She assumes the session ended when the PR went up and is about to check out the branch on her laptop to fix things herself.

She doesn't need to. A cloud session stays live after its pull request is created, and further edits happen in the same conversation. Lucía can paste the CI failure output or the reviewer's comments into the chat and ask Claude to address them.

If she'd rather not relay each failure and comment by hand, Claude Code has a feature named Auto-fix pull requests, which has Claude monitor the PR automatically.